A Developer API key, recognizable by its `sk-ant-api03-` prefix, is not a credential that the Claude Compliance API accepts. Most endpoints treat a request carrying one exactly like a request with no key: they return HTTP 404 with type `not_found_error` and the bare message `Not found`. The organization settings endpoint and the Security posture endpoint respond differently, with 401 `authentication_error`. Replacing the key with a Compliance Access Key (`sk-ant-api01-...`) or a Console Admin API key (`sk-ant-admin01-...`) gives the request a key type that the API accepts.